Between rooms at a house showing, Priya, a real estate agent, often wants help phrasing a listing detail before she forgets it. She would like Claude to be within reach on the first screen she sees when she picks up her iPhone.

Claude for iOS can be added to the Lock Screen on iOS 18 and above. The setup takes six steps:

1. Tap and hold the Lock Screen to open Customize Wallpaper.
2. Tap "Customize."
3. Choose "Lock Screen."
4. Click an empty area on either of the two bottom circular slots.
5. Scroll to add "Open Claude."
6. Click "Done" in the top right corner.

Once she has finished, Priya can tap and hold to open Claude for iOS from her Lock Screen while she walks from the kitchen to the garden.